The solo/split cost ratio compares the bill of a solo frontier agent with that of a Managed Agents orchestrator team, meaning a frontier planner plus cheap workers, on the same question. Token volumes vary from run to run, so any one printed ratio is a single sample. The stable part is the cost structure: the team's reading bills at the worker rate, while the solo agent's reading bills at the frontier rate.